**Q: One of our existing Claude Managed Agents agents has a custom tool named `ant__lookup`. Now new sessions fail with a 400 and unrelated agent updates are rejected. How do we get unstuck?**

Custom tool names, for tools your application runs, can't start with `ant__`. An agent that already stores such a tool accepts just one kind of update: one that sends `tools` without that tool. A new session that would run with the tool is refused with a 400, which explains the failures you see.

Send an update whose `tools` array leaves out `ant__lookup`. Updates replace `tools`, so include every tool you want to keep. Resend each custom tool's `permission_policy` too, because a custom tool sent without it silently resets to the default, `always_allow`.